**Can I size our Claude apps gateway replica count straight from the CPU numbers I measured in `load_test_mode`?**

Treat those numbers as a low estimate. In `load_test_mode`, the gateway discards each provider request and returns a canned reply, so no model request leaves the replica. Production does more work per request, since it also encrypts its traffic to the provider, and CPU per request in the test therefore reads lower than it will in real use.

The version matters too. The mode requires Claude Code v2.1.282 or later on the gateway server, and before v2.1.283 the estimate reads much lower still. Confirm the replica count you arrive at by running a small pilot against the real provider.